**`attributes` on a Claude API federation rule**

The `attributes` field of a Claude API federation rule is meant for CEL expressions in the shape `{name: expr}` that extract named values from JWT claims. It is not yet supported. A Create Federation Rule request (`POST /v1/organizations/federation_rules`) with any non-empty `attributes` value is rejected with 400, and the field is always null in the returned `FederationRule` object.